**A user did something ten seconds ago and it isn't in the Compliance API Activity Feed. Bug? Also, can I still look it up years from now?**

Ten seconds is inside the normal delay. Activities in Anthropic's Compliance API become queryable within 1 minute of occurring, so query again once that minute has passed. One category is an exception: Security posture activities can take longer than 1 minute to become queryable, so a pipeline that ingests them needs more slack than the general figure suggests.

As for later lookups, activities are retained for 6 years. The feed normally holds only what was recorded after the Compliance API was first enabled for your organization; Access Transparency events, for enrolled organizations, can predate that.